**Q: I review long contracts all day and want to try Claude on them. Is there an Anthropic walkthrough aimed at that kind of text?**

Yes. The Claude Cookbook guide "Summarization with Claude", published on August 7, 2024, covers a range of techniques for summarizing documents with Claude, and its focus is legal documents. It chose that emphasis because legal text is often long and tedious to read, especially when it is full of fine print and legal terminology. The guide works through crafting summarization prompts, extracting specific metadata from documents, and handling documents longer than typical token limits. It also covers evaluating summary quality with automated methods such as ROUGE scores and custom Promptfoo checks, and improving results iteratively. The techniques are meant as a framework you can apply to your own use cases as well.